A data engineer named Oskar installs a plugin for everyone in his pipeline repository, then notices the terminal saying that the catalog went into his personal settings. He wonders whether his project flag was ignored.

```bash
claude plugin install deploy-helper --marketplace your-org/plugins --scope project
```

This is how the Claude Code shell command (v2.1.292 or later) behaves. When `--marketplace` points to a marketplace, or plugin catalog, that is new to the machine, Claude Code declares it in user settings even with `--scope project`. The terminal shows `Added marketplace: <name> (declared in user settings)` and the install follows.

The new marketplace passes through the same organization policy checks as `claude plugin marketplace add`. If Oskar had already added a marketplace from that source, the command would reuse the existing one.